**"But nothing slow has run yet"**

A developer of a museum audio guide builder is puzzled: a brand-new conversation, with no tool call so far, hits an error about a feature for long-running tool calls. Every request comes from one shared template.

On the Claude Messages API, a request uses async tools if it has any one of three things:

- the wait tool, which is always named `wait`
- a running result, meaning a `tool_result` with `status: "running"`
- a late result, one that follows an earlier result of the same call

The template declares the wait tool in `tools`, and that alone is enough. Rules that apply to requests using async tools, such as needing a model that supports them, therefore apply from the first turn. To see whether a request counts, the developer checks `tools` and the results in `messages`.